**Code review: adding a deploy tool to a Claude async tool loop (Python, Messages API)**

The change adds a slow `deploy` tool to a loop for async tools, in which slow calls get an immediate running result and their final output follows as a late result. The application's own `start_deploy` helper launches a child process:

```python
case "deploy":
    first_results.append(start_deploy(call.id, call.input))
```

**1. A startup error escapes the loop.** If `start_deploy` raises, the loop ends before it stores Claude's response. Late results that were ready to go out are lost as well, their calls stay `running`, and sending the conversation again can produce the `unexpected tool_use_id` error. Catch the exception and answer the call as failed. Quick tools that fail need the same treatment.

```python
case "deploy":
    try:
        first_results.append(start_deploy(call.id, call.input))
    except Exception as error:
        first_results.append(
            {
                "type": "tool_result",
                "tool_use_id": call.id,
                "content": f"{call.input.get('service')}: could not start: {error}",
                "status": "failed",
            }
        )
```

**2. Output should name its work.** The error text above leads with the tool's `service` input on purpose. Async tool output should restate what identifies the job, in errors as well as successes, just as `run_tests` in Anthropic's tutorial starts its output with the package name. Please do the same for the final deploy result.

**3. The deploy has no time limit.** Slow work needs one so that every call eventually ends. Also confirm that the cleanup code, which runs when the loop stops, can halt this work, including the child process.

**4. The log is not fully ours.** Real output such as a test log can contain text from outside our control, so treat it as untrusted. A deploy is also a risky step, like a payment, and should follow Anthropic's guidance on handling async tool output safely.